`localhost`, `127.0.0.1` and `[::1]` are the hosts that a desktop or CLI app can use in a local redirect URI for signing in with Claude, a beta feature whose behavior can change. A redirect URI is the address that receives the callback from the authorization request, and registering one of these three hosts lets the app receive that callback locally. Client type is no barrier. Both types qualify, including a public client, which is a client that sends no client assertion.